**Questions from a Research Lab About Claude's Open Targets Connector**

*We generated our own list of candidate drug targets. Can Claude help us check it against existing evidence?*

Yes. The Open Targets connector links Claude to the Open Targets Platform, and academic researchers at all levels can use it to contrast their data with existing data. Viewing association evidence and prioritization analyses for a self-generated target list is one example.

*Our statistical geneticist wants to review the genetic studies behind one gene. What should he ask?*

For PSEN1 in early onset Alzheimer's disease, a suitable prompt is "Do you have any GWAS evidence for PSEN1? What studies are there?" GWAS stands for genome-wide association studies. The Platform can respond with the studies and credible sets containing PSEN1, plus variant-level information, metadata about the studies and links to the original publications. He can keep querying the information in those studies and credible sets.

*Is there anything on the safety of a target?*

Safety data is available. Asking "Are there known safety events associated with targeting PTGS2?" brings back safety information from multiple sources. The user can go deeper into that information and compare it across different targets.

*Does the connector cover only some of the Platform's data sources?*

It includes all of the sources listed in the Open Targets Platform documentation.

*Could a prompt alter data in the Platform?*

No. The connector makes the Open Targets Platform GraphQL API accessible in read-only form, so prompts retrieve data without modifying it.